hubspot-campaign-attribution is one of the skills included in HubSpot Skills - Automations.app, a plugin in the Claude marketplace. According to its listing, the skill audits three related things in HubSpot: campaign attribution, sourced and influenced reporting, and credited pipeline or revenue. Attribution here means the assigning of credit for results to campaigns, so the audit examines how campaigns are credited and how that credit is reported.